A question about something that happened in August 2026 falls after the period that Claude Fable 5.1 knows best, even though the model was released on September 1, 2026. Its training data cutoff is June 2026, and the date through which its knowledge is most extensive and reliable is June 2026 as well. That second date is what Anthropic calls the reliable knowledge cutoff.